**`per_helper_instructions` and `base_instruction`**

`per_helper_instructions` and `base_instruction` are the inputs that the `create_subagents` tool handler reads in the Python Claude Cookbook notebook "Multi-agent teams under latency pressure and budgets" (September 18, 2026). The handler starts one helper agent per entry in `per_helper_instructions`, up to the free slots under `MAX_HELPERS`, and runs each through `asyncio.create_task`. A helper's task text is the shared `base_instruction`, then its own brief, then `time_matters`, which holds the time-matters sentence when latency pressure is on and is empty otherwise.

```python
briefs = args["per_helper_instructions"]
# for each brief, in the run_agent call:
task=f"{args['base_instruction']}\n\n{brief}".strip() + time_matters
# then:
helpers[h] = asyncio.create_task(coro)
```